**Q: I'm modeling remote session `status` and `product_surface` from the Claude Compliance API as strict enums that throw on unknown values. Good idea?**

Strict enums will break your integration when new statuses or product surfaces ship. For remote sessions in Claude Enterprise organizations, `status` currently includes values like `active` and `archived`, and `product_surface`, the product that created the session, includes `cowork_remote` and `claude_tag`. A handler should pass through any `status` or `product_surface` value it doesn't recognize instead of rejecting the record. Apply similar tolerance to the response shape: ignore fields your handler does not expect in responses from the remote session endpoints under `/v1/compliance/apps/sessions/remote`.